Twice this quarter, an endpoint shipped without a test at Mateo's company. His workaround is a checklist in the team wiki that human reviewers often forget to open.

Code Review, Claude Code's reviewer for pull requests, can check such rules if they appear in `REVIEW.md`, the file of review-only instructions. Mateo adds the rules he wants flagged on every pull request:

```markdown
## Always check

- New API routes have an integration test
- Log lines don't include email addresses, user IDs, or request bodies
- Database queries are scoped to the caller's tenant
```

The heading and wording are his choice, because the file is freeform Markdown. He adds it at the repository root, merges it and protects the default branch, which some `REVIEW.md` instructions require.